A `.gitignore` copied from an old project hides every file that starts with `.terraform`, and the README at this aquarium-supply shop says only "install Terraform". The repository is about to gain a Claude agent that answers tank-care questions.

Both details need fixing for the Anthropic Terraform provider, which is in beta. The README should name Terraform 1.11 or later, because write-only secrets need that release. An older binary on a teammate's machine or in the pipeline should be upgraded before it runs this configuration.

The ignore rule should be narrowed so that the lock file, `.terraform.lock.hcl`, goes into version control:

```bash
git add .terraform.lock.hcl
```

Breaking changes are expected during the beta, so the root's `required_providers` entry for `anthropics/anthropic` also carries a `version` constraint such as `~> 0.3.0`, updated to the newest minor version on the Terraform Registry.